**Two sets of credentials for user profiles**

Some cloud setups for Claude involve two sets of credentials with separate jobs. Cloud platform credentials go on the requests sent to Claude. Credentials from an Anthropic organization on a different platform, most often the Claude API, serve only to manage the user profiles that tie requests to end customers. This split applies on three platforms: Microsoft Foundry, Amazon Bedrock, and Claude Models on Google Cloud (Google managed), where the profiles are created in that outside organization.